Higher cost per solved task in one test, and lower cost with a lower score in another: these are two ways a newer Claude model can fail to deliver a clean saving. The first happened on a coding benchmark, where Claude Fable 5.1 was cheaper per solved task than its successor running at default effort. The second appeared on a single research benchmark, where spend per task fell along with the score. The successor in both cases was Claude Fable 5.2, and the results are why a Claude API model upgrade needs measuring on the actual workload.